**Q: Right now my MCP server only logs when something throws. Is that enough?**

Errors are only one of five kinds of events worth recording. On every transport, a Model Context Protocol server should log what it is doing as it runs:

- Startup steps
- Resource access
- Tool execution
- Error conditions
- Performance metrics

Where the messages go depends on the transport. A stdio server can write to stderr, which the host application captures automatically, and it should keep logs off stdout. A Streamable HTTP server needs its own server-side log aggregation or OpenTelemetry, because the client does not capture its stderr.